**Why Conventional Debugging Is Slow**

Anthropic's article "Fix software bugs faster with Claude," published on October 28, 2025, covers using Claude.ai and Claude Code to analyze errors, trace root causes and implement fixes faster. Its starting argument is that understanding why code broke is usually harder than fixing the bug. It describes four conventional methods and says they work but are slow: each demands deep context about the system, plus correlation work that can stretch a 20-minute fix into a 3-hour investigation.

The first method is parsing logs and stack traces with tools like Splunk or ELK. It succeeds when error messages clearly point to the problematic code and the logs hold enough business context. Production systems, however, generate massive log volumes that take domain expertise to parse, and a stack trace shows where code failed, not why a validation rule triggered or what an external service returned.

Local reproduction, the second method, permits breakpoints and step-through debugging. Many production issues appear only under combinations of system load, third-party behavior and real user data that staging cannot replicate, and performance problems and race conditions behave completely differently under artificial test conditions.

The third method is instrumentation, meaning added logging statements and observability improvements. The insights are valuable, but the required production deployments introduce risk, and debug logging impacts performance in high-traffic environments. Instrumenting, deploying and waiting for reproduction often turns hours of debugging into days.

Finally, developers review recent commits, dependency updates and configuration changes through Git histories, pull request discussions and deployment logs. This can identify root causes, yet dozens of changes reach production daily across multiple services, and complex issues span repositories and involve interactions between seemingly unrelated modifications.